The `tools` list in a Claude API request accepts entries of different shapes. The web search server tool, which Anthropic runs, is declared with a versioned `type` and a `name`. A function written by the developer is declared with a `name`, a `description` and an `input_schema` for its arguments. Both shapes in Python:

```python
search_tool = {"type": "web_search_20260209", "name": "web_search"}

weather_tool = {
    "name": "get_weather",
    "description": "Get the current weather for a given location.",
    "input_schema": {
        "type": "object",
        "properties": {
            "location": {
                "type": "string",
                "description": "City and state, e.g. San Francisco, CA",
            }
        },
        "required": ["location"],
    },
}
```